Hana, a mobile developer, added a setting to move her Claude Code sessions onto Amazon Bedrock's Mantle endpoint, which has a model lineup separate from the standard Bedrock catalog. She isn't sure the change took effect and wants a quick check before she starts a long refactor.

The `/status` command in Claude Code answers this. Once `CLAUDE_CODE_USE_MANTLE` is set, its output should include this label:

```text
Amazon Bedrock (Mantle)
```

When that label is missing, the variable never made it to the Claude Code process. Hana should then make sure the variable is exported in the same shell she used to start `claude`, or put it in the `env` block of her Claude Code settings file, and check `/status` once more.